**Both creating and editing a telemetry destination are POST calls. One permission or two?**

Two, and the route decides which applies on Claude Platform on AWS:

```text
POST /v1/organizations/telemetry_destinations        CreateAccountTelemetryDestination
POST /v1/organizations/telemetry_destinations/{id}   UpdateAccountTelemetryDestination
```

Posting to the collection creates a destination; posting to an `{id}` updates an existing one. Both IAM actions are account-scoped and use `Resource: "*"`.

Be selective about who gets either of them. A single destination can export telemetry from every workspace in the organization, across every region, so these two actions belong only with principals you trust with all of that telemetry.